**CI keeps failing on formatting after Claude Code edits files. What's the hook config to auto-format?**

Use the `PostToolUse` event. Hooks run logic deterministically at points in Claude Code's agent lifecycle, and this one can format code after Claude writes or edits a file:

```
"PostToolUse": [
  {
    "matcher": "Write|Edit",
    "hooks": [{ "type": "command", "command": "bun run format || true" }]
  }
]
```

The `matcher` value `"Write|Edit"` targets the Write and Edit tools. The inner `hooks` entry has `"type": "command"` and runs `bun run format || true`. Formatting right after each Write or Edit is a common way to prevent CI failures. You can also ask Claude to add the hook for you.